**Can a tool on my MCP server actually get a user's PDF from Claude, or does it only ever see text?**

It can receive the file itself through file transfers for Claude connectors. These work in two directions. In an upload, a tool on your remote MCP server receives a user's file from Claude: someone asks Claude to save a PDF to a folder in your product, and your tool gets that PDF. In a download, your tool returns a file to Claude: someone asks for an export from your product, and your tool hands the export back. You can build uploads, downloads, or both. The feature relies on an experimental MCP extension, `io.modelcontextprotocol/files`, so expect breaking changes to it.